A vendor's Verification Portal link opens Anthropic's site for applying to programs, where a company that uses Claude in the vendor's product can seek zero data retention or Enterprise Frontier Safeguards (beta). The link also serves companies that Anthropic has already approved. Such a company uses it to link its organization, leaves out the application, and moves on to the step called Finish setup.